A request to join two Zoom meetings at the same time leaves several questions open. Is the platform Web, Windows/macOS, Android/iOS or Linux? Must audio/video run in both meetings concurrently, or is it enough to monitor or view one meeting while connected to the other? Do compliance constraints apply, for example on recording or transcription? These three points make up the "What to Clarify" list in the multiple-meetings reference of the Zoom plugin's meeting-sdk skill, in anthropics/knowledge-work-plugins.